Applying to Anthropic directly is the Enterprise Frontier Safeguards (EFS) arrangement in force when Anthropic has told a platform that its customers apply this way. The platform receives no eligibility list and marks nobody as eligible. Each customer must hold their own bucket and key, and each reviews their own Safety Cases. Zero data retention (ZDR) changes too: rather than checking which end customers are eligible and marking them, the platform follows the process for letting end customers apply for ZDR.